**Q: I administer Claude for our company and would like to know which connectors people actually use. Is there an API for this?**

Yes. The Claude API has a beta endpoint for it called Get Connector Usage:

```
GET /v1/organizations/analytics/connectors?date=2026-03-10
```

It returns usage metrics for your organization's connectors for the UTC day you name in `date`. To cover a range of days instead, send `starting_date` and optionally `ending_date`. Results come back sorted by connector name unless you choose another sort field, and they are paginated with a cursor: each response's `next_page` value goes into the `page` parameter of the following request. Your organization must be on a Claude Enterprise plan, and the API key needs the `read:analytics` scope.